A yoga instructor's booking site runs live classes in the browser, and a student who arrives ten minutes late sees empty tiles where the others should be. The developer had only written code that reacts when someone's camera turns on.

The partner-built Zoom plugin in Anthropic's knowledge-work-plugins repository covers this case. Its "Singleton Hierarchy: Navigation Guide" for the Zoom Video SDK for Web lists, as a practical rule, that an app joining mid-session should render the participants already present once the join completes. The same guide shows event-driven rendering, which attaches video when a `peer-video-state-change` event reports `'Start'`. The mid-session rule adds a separate pass over the people who were there first. After joining, the app fetches them with `client.getAllUser()` and attaches video for each one whose camera is on, other than the current user.